**Q: The skill I pulled from an MCP server says "Read `references/checklist.md`". Relative to what, and where do I fetch it from?**

Relative to the skill's root directory. Clients of the MCP Skills extension resolve relative references against that root, so in the `code-review` skill, whose instructions are at `skill://code-review/SKILL.md`, the path `references/checklist.md` becomes `skill://code-review/references/checklist.md`.

Fetch the resolved URI with `resources/read`, the same method used for `SKILL.md`, and send the request to the server that the skill came from. All skill reads use the originating server, because a skill's identity is made up of the originating server's identity together with the skill URI.